In a dental lab's admin panel, a "Back" button on the list of agent runs works only because the browser keeps a stack of every cursor it has seen. A page refresh wipes the stack, and the button dies.

The session list in Claude Managed Agents learned to page backward on June 30, 2026. From that date, a response from `GET /v1/sessions` included a `prev_page` cursor beside the `next_page` cursor. A cursor is a value that marks a position in the list. To step back, the client sends the `prev_page` value as the `page` parameter:

```
GET /v1/sessions?page=<value of prev_page>
```

The API then returns the previous page of sessions. The developer can throw away the home-made stack and wire "Back" to whichever `prev_page` value came with the page that is currently on screen.